Anthropic's policies and guidelines for collecting Claude's training data are meant to minimize the privacy impact on individuals. Under them, Anthropic does not access password-protected pages and does not bypass CAPTCHA controls. For data that it licenses, such as datasets obtained under commercial agreements with third-party businesses, Anthropic undertakes due diligence. These steps apply during data collection and the training process.